# Annotated configuration: a web fetch tool for a product-manual assistant

An assistant built on the Claude Messages API answers questions from a vendor's online manuals. This entry in the request's `tools` array gives Claude the web fetch tool:

```json
{
  "type": "web_fetch_20260318",
  "name": "web_fetch",
  "allowed_domains": ["docs.example.com"],
  "citations": { "enabled": true },
  "use_cache": false,
  "response_inclusion": "excluded"
}
```

**`type`.** The version gates two lines below: `use_cache` needs `web_fetch_20260309` or later, and `response_inclusion` needs `web_fetch_20260318` or later. On Microsoft Foundry, deployments hosted on Azure support neither, since they offer only `web_fetch_20250910`.

**`allowed_domains`.** Fetches are limited to the listed domains. The opposite approach, `blocked_domains`, names domains never to fetch from. A definition can't combine the two.

**`citations`.** Omit this line and there are no citations. Web search always has them on, whereas web fetch starts with them off. Enabling them lets Claude point to specific passages in the manuals it fetched.

**`use_cache`.** `false` skips the cache and retrieves fresh content at the price of higher latency. The assistant adds this line only to requests where the user explicitly asks for the current page.

**`response_inclusion`.** `"excluded"` suits agentic workflows that have no use for raw page content. It removes nested `server_tool_use` and result block pairs, but only where a code execution call consumed the fetch and completed in the same response. Such calls come from dynamic filtering, in which Claude runs code to filter fetched content (Claude 4.6 and later models and Claude Mythos Preview).

On Claude Managed Agents, the placement differs: `allowed_domains`, `blocked_domains` and `max_content_tokens` go on the `web_fetch` entry of the agent toolset, which has no `citations` option.